Mariana is building a Windows desktop tool for remote violin lessons, and she wants buttons that turn the teacher's camera on, turn it off, and swap to a second camera aimed at the fingerboard. In the Windows (C++) Zoom Video SDK, these actions go through the video helper. The video-sdk skill of the partner-built Zoom plugin, in Anthropic's knowledge-work-plugins repository, describes this helper as a singleton, meaning a single instance that the app fetches from the SDK object rather than constructs.

```cpp
IZoomVideoSDKVideoHelper* videoHelper = sdk->getVideoHelper();

videoHelper->startVideo();
videoHelper->stopVideo();
videoHelper->switchCamera(deviceId);
```

Her on and off buttons call `startVideo()` and `stopVideo()`, and the swap button calls `switchCamera(deviceId)`. Video events reach her through the delegate, the class that implements `IZoomVideoSDKDelegate`, in the callback `onUserVideoStatusChanged`.